**Progressive disclosure begins with discovery**

Progressive disclosure is the level-by-level way Claude loads Agent Skills in the Claude API. Its first level is discovery. Claude reads each Skill's metadata, meaning the name and description, and learns from it which Skills exist. The full instructions of those Skills remain unloaded during this level. Loading them for a Skill that is relevant to the task is the second level.